A market-research product is deployed for several clients, each on a different cloud: one on AWS, one on Google Cloud, one on Microsoft's platform. The engineering lead wants a single model across all of them and is also curious about a faster option for the interactive demo.

Claude Opus 5.5 (`claude-opus-5-5`) covers each of those environments. It is available in five places:

- the Claude API
- Claude in Amazon Bedrock
- Claude Platform on AWS
- Claude Models on Google Cloud (Google managed)
- Claude in Microsoft Foundry

The AWS client therefore has two routes, Amazon Bedrock or Claude Platform on AWS.

For the demo, the feature to look at is fast mode. It is a research preview, and it is available for Claude Opus 5.5 on the Claude API. The lead can run the demo through the Claude API to try fast mode, while client deployments use the model on their own platforms.